**`ModelCapabilities` and `CapabilitySupport` in the Claude Models API**

`ModelCapabilities` is the object in the Claude Models API that holds model capability information. Individual capabilities are reported with a smaller object, `CapabilitySupport`, which indicates whether a capability is supported. `CapabilitySupport` has a single field, a boolean named `supported`, and that field says whether the model supports the capability in question.

```
CapabilitySupport object
  supported: boolean
```